**Before I commit: is prompt caching limited to certain Claude models, and will it survive an agent that uses tools and sometimes gets screenshots?**

Prompt caching is supported on all active Claude models, so any active model will do. It also works alongside other Claude API features, including tool use and vision.

The word "sometimes" is the risk in your setup. Changing whether there are images in a prompt breaks the cache, so going from a text-only prompt to one containing a screenshot, or the reverse, invalidates it. Modifying tool use settings breaks the cache too. Keep those settings stable across requests where you can, and expect a new cache entry to be needed when image presence changes.